To stop a weekend playlist-curation job from hanging, a radio station's developer is tempted to write a loop that says yes to everything the agent asks permission for. The studio is empty on weekends.

Claude Managed Agents (beta) answers a paused tool call through a `user.tool_confirmation` event. A paused call is a tool event with `"evaluated_permission": "ask"`. Its `id` goes in `tool_use_id`, and `result` is either `allow` or `deny`. The decision should come from a person or from a rule that the developer writes. An unattended run should answer `deny`, and a client should never answer `allow` to every paused call. The weekend job therefore sends:

```bash
curl -X POST https://api.anthropic.com/v1/sessions/$SESSION_ID/events \
  -H "Content-Type: application/json" \
  -H "x-api-key: $ANTHROPIC_API_KEY" \
  -H "anthropic-version: 2026-10-21" \
  -H "anthropic-beta: managed-agents-2026-04-01" \
  -d '{
    "events": [
      {
        "type": "user.tool_confirmation",
        "tool_use_id": "sevt_abc123",
        "result": "deny"
      }
    ]
  }'
```